**Can I add a private repo to a running Claude Code cloud session if I only have read access? Also, why does my new routine want to run a few minutes after the hour?**

Both come from the Claude Code 2.1.283 release. When you add a private repository to a cloud session that is already running, and your GitHub account can read it but cannot push to it, the repository now attaches for reading. As for routines, new schedules default to a few minutes past the hour. A note accompanies that default, saying that routines set exactly on the hour can start several minutes late.